**Q: Platform availability and status for the Claude "resubmit refused batch requests" pattern? Specifically wondering about bedrock-runtime and Foundry.**

It's listed as stable on both. The pattern means reading a Message Batch's results, picking out requests a safety classifier declined (type `succeeded`, stop reason `refusal`), and resending them to another model. Its status on each listed platform is:

| Platform | Status |
|---|---|
| Claude API | stable |
| Amazon Bedrock | stable |
| Amazon Bedrock (bedrock-runtime) | stable |
| Claude Platform on AWS | stable |
| Claude Models on Google Cloud (Anthropic managed) | stable |
| Claude Models on Google Cloud (Google managed) | stable |
| Microsoft Foundry | stable |

None of these seven entries is marked beta, and the two Google Cloud offerings are listed separately with the same status.